**Our product's Claude sign-in code already builds a request to `auth.claude.com`. What's different when it starts inside the connector flow?**

In connector sign-up, a beta feature, your sign-in request runs inside the authorization request that Claude sent you, which you saved under a random value. Adjust your request in these ways:

- Use the redirect URI that points to your authorization server.
- Set `state` to the random value under which Claude's request is saved.
- Keep your `nonce` and code verifier under that same random value.
- Take nothing from Claude's request. None of its values can be reused in yours.
- Omit `offline_access` from `scope`.

When the person returns, your `state` is how you find Claude's saved request again.